The Claude Community Ambassadors program, which Anthropic runs for leaders of local Claude communities, is global. Ambassadors can come from any background and from anywhere in the world, and Anthropic says it actively prioritizes geographic diversity. A city is not limited to one member, because multiple Ambassadors can operate in the same city.